An account executive at a packaging supplier has been travelling. She needs to know whether any deals moved forward and whether the internal wiki pages she relies on have changed.

Anthropic's Enterprise Search plugin includes a digest skill that tells Claude what to collect from each connected tool, including the CRM, where customer accounts are tracked, and the knowledge base, where wiki pages live.

The CRM step gathers opportunity stage changes, new activities logged on accounts the user owns, and updated contacts or accounts. A deal of hers that moved to a new stage would fall under the first of these.

The knowledge base step gathers recently updated documents in relevant collections and new documents created in watched areas.

In the skill's instructions, these two categories appear under the placeholders `~~CRM` and `~~knowledge base`.